An engineering manager whose organization uses the Claude Platform may want a daily table with one entry per developer: Claude Code sessions, tool acceptance, lines of code, commits, pull requests, and an estimate of cost split by model. Anthropic reports all of these productivity metrics per user and per day through one part of the Admin API, called the Claude Code Analytics API.